A keyword router sits in front of a wedding-planning agent: when a message mentions "budget" it prepends spreadsheet guidance, and when it mentions "vendor" it prepends the company's contract checklist. The developer asks whether he must keep separate trigger logic for each kind of guidance after moving to Claude Managed Agents (beta).

He does not. Skills, the reusable file-based packages of expertise in Claude Managed Agents, all work the same way: the agent uses a skill automatically when it is relevant to the task. That holds for pre-built Anthropic skills such as `xlsx`, for custom skills uploaded to the workspace, and for skills loaded from a GitHub repository mounted on the session.

So he attaches `xlsx` and a custom contract-checklist skill through the `skills` array of his `claude-opus-5-6` agent and retires the router. Each skill still costs a modest amount of the session's context window.